The `/pre-meeting` skill in Anthropic's Claude for Financial Advisors plugin limits how a platform's flag, such as fund health or a risk flag, or a platform's fund idea may be worded. It is phrased as something to discuss, never as a move on the holding (review, swap, trim, sell). Wherever it appears in the agenda, talking points or action items, it carries a † mark, with one line beneath: "† flagged by [platform] for discussion; not a recommendation".